`BetaManagedAgentsUserToolConfirmationEventParams` is the Anthropic Java SDK class that answers a Claude Managed Agents tool call paused for the client's decision. Its builder takes `toolUseId`, which is the `id()` of the tool-use event, and `result`, set to `Result.ALLOW` or `Result.DENY`. The built event is added to `EventSendParams` and sent to the session. Here `call` is the typed tool-use event from the stream.

```java
client.beta().sessions().events().send(session.id(), EventSendParams.builder()
    .addEvent(BetaManagedAgentsUserToolConfirmationEventParams.builder()
        .toolUseId(call.id())
        .result(BetaManagedAgentsUserToolConfirmationEventParams.Result.ALLOW)
        .build())
    .build());
```